**Do I need to tell Playwright where the browser lives? First time scripting it in a Claude Managed Agents cloud sandbox.**

No configuration is needed. The cloud sandbox in Claude Managed Agents (beta) sets the environment variable `PLAYWRIGHT_BROWSERS_PATH` to `/opt/pw-browsers`, and the pre-installed Playwright packages find Chromium there on their own. You can see the setting from a shell:

```bash
echo $PLAYWRIGHT_BROWSERS_PATH
# /opt/pw-browsers
```

Two details matter. Chromium sits at `/opt/pw-browsers/chromium` and is not on `PATH`, so the shell will not find it by name. Also, the Python Playwright package is installed for the `python3` interpreter, so run Python browser scripts with `python3`. Keep the pre-installed packages, since another Playwright version would look for a browser build that is not present.